**Q: What does the privilege-log-review skill do before it looks at any log entries?**

It starts with research. The privilege-log-review skill, part of the litigation-legal plugin in Anthropic's claude-for-legal repository, opens its workflow with Step 0, which tells Claude to work out what the forum demands of a privilege log. That means FRCP 26(b)(5)(A) or the state equivalent, any local rule variant, and the judge's standing orders. From those, Claude is to identify the fields the log must contain, how much description each entry needs, and whether category logs or metadata logs are accommodated. The skill asks for primary sources to be cited for these requirements, and entry-by-entry review comes only after this step.